# Comparison: Zoom Authentication Failures That Call for a New Token and Those That Point Elsewhere

The Zoom Meeting SDK for Windows authenticates with a JWT (JSON Web Token) and reports the result as an `AuthResult` code. The Windows authentication guide in the Zoom plugin, a partner-built plugin in Anthropic's knowledge-work-plugins repository, pairs each code with a remedy, and several remedies fall into two groups.

**Remedied with a new token.** Code 3, `AUTHRET_JWTTOKENWRONG`, signals an invalid JWT, and the advice is to regenerate it. Code 10, `AUTHRET_JWTTOKENEXPIRED`, signals that the JWT has expired, and the advice is to generate a fresh one. Code 10 has one meaning, while code 3 has four listed causes:

1. The token expired, typically after 24-48 hours.
2. The wrong SDK Key/Secret was used to generate it.
3. It was generated for a different app.
4. It is malformed.

For code 3, the guide recommends generating a fresh JWT from the Zoom Marketplace, verifying that the SDK credentials match, and checking that the token starts with "eyJ" and has two dots. The credentials are at https://marketplace.zoom.us/ under "Develop" → "Build App" → "Meeting SDK", where the "App Credentials" tab holds the SDK Key (Client ID) and SDK Secret (Client Secret). A token can be made with the built-in JWT generator or created manually.

**Remedied elsewhere.** Three codes have suggested fixes that concern the network or the SDK. `AUTHRET_OVERTIME` (4) is a request timeout, so the network should be checked. `AUTHRET_NETWORKISSUE` (5) is a network problem that points to the firewall or internet connection. `AUTHRET_CLIENT_INCOMPATIBLE` (7) is an SDK version mismatch, answered by updating the SDK.